A backend developer at a logistics firm sent one request to add Claude to a dispatch channel and configure it, got an error back, and assumed nothing had happened. With the beta Claude API endpoint Set Up Slack Channel for Claude Tag (`POST /v1/organizations/claude_tag/slack_channels`), that assumption can be wrong. The optional `settings` object, with `enabled`, `environment_id`, `guest_policy`, `instructions`, `model` and `reply_mode`, is applied the way Update Slack Channel applies it, but only as a second step after setup. If that step is refused, the response is the refusal, yet the channel remains set up with every setting unset. The error's `details.slack_channel_id` gives the channel's identifier. He can read it from there, correct the refused value and send the settings again.